**Starting with only a goal number**

No file has to be attached for a fundraiser to see what a campaign goal requires in the Claude app. Someone who has only a figure that was floated in a board meeting can type it straight into the prompt. From that single number, Claude can lay out the donation tiers, from the lead gift down, as an inline gift pyramid. Any numbers the user wants to supply go in the text of the message.